**Updating stored state after a thread restarts from its summary**

*Q: We persist a "last response ID" and a local transcript per conversation. What has to change in our database once a Claude message thread is recreated from a compaction summary?*

Both fields change. Under threshold compaction (beta, the `compact_20260112` edit), the create request that carries the summary begins a new thread, and you continue it from the `id` of its first response. Store that ID. The ID of the response that delivered the `compaction` block is unusable, because the API doesn't store that response and a continue request from it returns a 404 error.

Your working transcript now begins at the `assistant` message containing the `compaction` block. Should a later 404 error force you to replay the conversation, replay from that message rather than from the original opening turn.